A finance director asks the editor of a company blog whether the $5,000 spent on articles last quarter paid off, and why so many visitors leave after one page.

The content marketing definitions in Anthropic's `performance-report` skill, which ships in the marketing plugin of the knowledge-work-plugins repository, give the editor two formulas. Content ROI is revenue attributed / content production cost, so $15,000 of attributed revenue against $5,000 of cost comes to 3. Bounce rate is single-page sessions / total sessions, and it speaks to content-audience fit and UX (user experience).

To round out the answer, the skill also tracks pageviews, unique visitors, average time on page, scroll depth (how far users scroll on a page), social shares, backlinks earned (external links to the content) and lead generation, meaning leads attributed to content.